Tomás is building a line-by-line text filter for Claude's replies. He will use it in the Claude Code terminal and in nightly `claude -p` jobs, and he wonders whether he must handle half-finished lines.

A MessageDisplay hook, which Claude Code runs on assistant message text, suits the job. Its `delta` input field contains the lines completed since the previous batch, with their terminating newlines, for example `"Here is the plan:\n"`. Every batch holds whole lines, with one exception: the final batch of a message may stop mid-line. His filter therefore must not require a trailing newline when `final` is `true`.

His nightly jobs behave differently. In `claude -p` and Agent SDK runs, the hook is called once per message, and `delta` carries the entire message, so the filter has to accept many lines in one call.